The first time you deploy a Claude model in the Microsoft Foundry portal, an extra step appears before you configure the deployment. You are asked to read the Azure Marketplace terms and to select an industry. Accepting the terms and subscribing to the Azure Marketplace offer then happen together, in a single action, when you select **Agree and Proceed**.